Helena runs operations for a small law office and has commissioned a page where each partner can see their own Zoom details, permissions, assistants and schedulers. Her contractor wants a permission that fits that short list.

In the classic OAuth scopes reference bundled with the Zoom plugin (anthropics/knowledge-work-plugins), the closest match is `user_profile`. An OAuth scope is a named permission an app requests, and this one is described as "View your profile information". It is associated with five APIs: Get a user, Get a user's token, Get user permissions, List user schedulers and List user assistants. Those cover everything on Helena's page. The name is written simply `user_profile`, without a `:read` suffix. Calls such as List users and Get user settings are not among its five; both are listed under `user:read`.